Tomás is automating configuration for a university research computing office. A new lab needs its first Claude Code configuration, and an older lab needs its existing one overwritten. He wonders whether he has to write two separate routines.

He does not, because the beta Claude API covers both cases with one endpoint, Set RBAC Group Claude Code Managed Settings:

```
POST /v1/organizations/claude_code/managed_settings/rbac_groups/{rbac_group_id}
```

This call creates or replaces the Claude Code managed settings of an RBAC Group, meaning a role-based access control group, identified by `{rbac_group_id}`. For the new lab's group, the `POST` creates settings. For the older lab's group, the same `POST` replaces the ones already stored. Since replacement is what happens to existing settings, Tomás can first send a `GET` to the same path to retrieve the current version.